`z.record()` in TypeScript and `dict` in Python are map types, meaning they describe an object without listing keys. For Claude structured outputs, the TypeScript and Python SDKs send such a field as an object whose `properties` is empty. The Claude API accepts that, but Claude can return only `{}` for the field. Java and Ruby behave differently: their SDKs raise an error for a map, dictionary, or record type. Where the keys are known ahead of time, the replacement is a nested Pydantic model in Python or `z.object()` in TypeScript.